An independent grocery chain hosts its product-description tool on an on-premise Kubernetes cluster. The cluster reports its token signer as `https://kubernetes.default.svc.cluster.local`, an address that the public internet can't reach, and the developer still wants the pods to authenticate to the Claude API.

Workload Identity Federation (WIF) on Claude Platform covers this with the `inline` JWKS source, where the cluster's keys are pasted into the federation issuer, Anthropic's record of the token signer. He fetches the keys from inside the cluster:

```bash
kubectl get --raw /openid/v1/jwks
```

Then he registers the issuer:

```json
{
  "name": "onprem-k8s",
  "issuer_url": "https://kubernetes.default.svc.cluster.local",
  "jwks": {
    "type": "inline",
    "keys": [{ "kty": "RSA", "kid": "...", "n": "...", "e": "AQAB" }]
  }
}
```

The command returns an object shaped like `{"keys": [...]}`. Only the contents of the `keys` array get pasted; the surrounding wrapper is left out.